**All my other windows vanished while Claude was controlling an app on my computer. Is that a bug?**

It's intended. When computer use in Claude Desktop isn't running in the background, Claude hides your other windows while it works so that it interacts with only the app you approved. Once Claude finishes, the hidden windows are restored. The setting that controls this is **Unhide apps when Claude finishes**, in the **Computer use** section under **Settings > Capabilities**. If your windows stayed hidden after the task ended, check whether that setting was turned off. On macOS 15 or later, and on Windows with a Pro, Max, or Ultra plan, computer use can also run in the background in approved apps while you keep working.